**Images are only needed on the opening turn of my chat. May I fall back to `mcp-client-2026-09-15` for the follow-ups?**

That will fail once the history holds an image. With the MCP connector, the beta feature that reaches remote Model Context Protocol (MCP) servers from the Claude Messages API, a request containing an image inside an `mcp_tool_result` block returns a 400 error under any `mcp-client` header other than `mcp-client-2026-11-21`. It makes no difference that the new turn asks for no further pictures, because the earlier one is part of the request.

Continuing correctly takes two things. Include the assistant message exactly as you received it, and send `mcp-client-2026-11-21` again on every later request in the conversation.